Tom, an office manager at a firm on Claude Enterprise, wants to put the team's favorite Claude helpers in front of everyone. His list has four: a meeting-notes helper a coworker sent him, the built-in PowerPoint helper, a template he installed from the company library, and an onboarding checklist he wrote. All four are skills, and the "Publish to org" button is how a member offers one to the organization. Only the checklist qualifies. Claude doesn't let a user publish three kinds of skills: those shared with them by someone else, Anthropic's built-in skills, and those installed from the organization's library. That rules out the meeting notes, the PowerPoint skill and the library template. For his own checklist, Tom also needs the organization's Publishing setting to be on; if the button is missing there, he should check with the owner.